Search terms, keywords, placements and audiences can all take ad spend without producing conversions. Adspirer Marketing Analytics, a plugin for Claude, can review such non-converting spend across connected ad platforms and put forward a proposed fix for each item. The review itself is read-only, and it is run with the following command:

```
/wasted-spend
```